**Size and time budgets for MCP servers in Claude**

A Model Context Protocol (MCP) server gives Claude access to a product or its data, and people who use Claude see that server as a connector. When Claude calls one of the server's tools, two quantities are limited: how large the result is, and how long the call lasts. A developer building such a server should design every tool to stay within both limits. The limits are not uniform, because the hosted surfaces (claude.ai and Claude Desktop) apply different ones than Claude Code does.

| Limit | claude.ai and Claude Desktop | Claude Code |
| - | - | - |
| Largest tool result | about 150,000 characters | 25,000 tokens; change it with `MAX_MCP_OUTPUT_TOKENS` |
| Time allowed for a tool call | 240 seconds per call | configurable with `MCP_TOOL_TIMEOUT` |

Notice that the two size limits use different units. On claude.ai and Claude Desktop the ceiling is counted in characters, and the figure of 150,000 is approximate. Claude Code counts tokens and sets its maximum at 25,000, a value that `MAX_MCP_OUTPUT_TOKENS` can change.

The timeout applies to each tool call separately. On claude.ai and Claude Desktop a call has 240 seconds, which is four minutes. Claude Code makes the timeout adjustable through `MCP_TOOL_TIMEOUT`.

Since Claude connects to a remote server from both kinds of client, a tool has to be checked against both columns of the table. A search tool, for example, should return an amount of text that fits the character limit on claude.ai and also fits the token limit in Claude Code.